Asking a refresh for more than the person approved fails in the beta for signing in with Claude, and the remedy is to send no `scope` or only scopes that were approved. Requesting a scope that isn't allowed for your app also fails, at the token endpoint or the pushed authorization request (PAR) endpoint. That one is fixed by removing the scope or turning it on under the app's **Permissions** tab. Both failures return the error code `invalid_scope`.